**Do I have to `/clear` and lose my whole Claude Code session after an Inference hooks block?**

Not necessarily. `/clear` starts over, but `/rewind` lets you go back instead. Inference hooks send each governed request in a Claude Enterprise organization, whole conversation included, to an AI security server, so the denied content has to come out of what Claude Code sends next.

1. Run `/rewind`.
2. Select the prompt that first brought the content in, which may be earlier than the one that was denied.
3. Choose **Restore conversation** if you're asked.
4. When the prompt returns to the input field, edit it or clear it.